An author who wants to call a spreadsheet Skill "Claude Spreadsheet Tools" has to change more than one thing. The uppercase letters and the spaces fall outside the permitted set of lowercase letters, numbers and hyphens. The word `claude` has to go as well, because it is reserved, just like `anthropic`. A value such as `analyzing-spreadsheets` passes each check. These constraints belong to the `name` field, which every Agent Skill must supply in the YAML frontmatter of its `SKILL.md` file.